**I switched Claude Code to Manual mode, but my hook's check for `permission_mode == "manual"` never matches. What am I doing wrong?**

The string `"manual"` is never sent. The mode labeled **Manual** reaches hooks as `"default"`, which means scripts that match `"default"` keep working. Change your comparison to that value.

The `permission_mode` field in hook input reports the current permission mode as one of six strings: `"default"`, `"plan"`, `"acceptEdits"`, `"auto"`, `"dontAsk"` or `"bypassPermissions"`. If the check still fails after the fix, confirm that the event you hooked includes the field at all, because not all events receive `permission_mode`. A `PreToolUse` payload for a Bash command is one example that does:

```json
{
  "permission_mode": "default",
  "hook_event_name": "PreToolUse"
}
```